**I stopped an artifact's task in /tasks. Will republishing turn replies back on?**

*I figured publishing the page again would reset everything, but Claude still isn't answering comments on it.*

Republishing doesn't undo that stop. When you stop an artifact's watch task in Claude Code's `/tasks` list, Claude quits replying automatically to comments on that one artifact, and publishing it again leaves replies off. The stop also carries over if you resume the session later.

You can ask Claude to resume replies on that artifact, but Claude isn't always able to. For a temporary break, a single Ctrl+C at an idle, empty prompt is the lighter option, since it pauses replies on all watched artifacts only until your next message. Automatic replies require Claude Code v2.1.228 or later.